A DevOps engineer has a working Zoom automation script on a laptop and must now run it in production alongside its token cache. For this step, the Zoom plugin for Claude supplies a docker-compose file in its guide "Backend Automation with Server-to-Server OAuth". It defines two services: `redis`, from the image `redis:7-alpine`, and `automation-service`, which is built locally and depends on Redis.

```yaml
version: '3.8'
services:
  redis:
    image: redis:7-alpine

  automation-service:
    build: .
    environment:
      - ZOOM_ACCOUNT_ID=${ZOOM_ACCOUNT_ID}
      - ZOOM_CLIENT_ID=${ZOOM_CLIENT_ID}
      - ZOOM_CLIENT_SECRET=${ZOOM_CLIENT_SECRET}
      - REDIS_URL=redis://redis:6379
    depends_on:
      - redis
```

The three Zoom credentials reach the container as environment variables, and `REDIS_URL` points the service at the `redis` container on port 6379.